**Keeping users from being asked to approve organization settings**

An IT administrator rolling out Claude Desktop for Claude for Government may want users across all devices to skip the **Apply settings from your organization?** window. What triggers that window is how the bootstrap address, the pointer to Claude for Government, got onto the device: in-app entry and per-user settings both need the user's **Allow** click. To end the prompt fleet-wide, avoid those two routes and deliver the address through machine-wide device management.